Stopping an agent's access, in self-hosted Claude Managed Agents with workload authorization grants (beta), involves removing the MCP server's entries and toolsets from the agent and its subagents, having the authorization server refuse them and revoke their tokens, restarting the servers, and revoking other vault credentials for that MCP server. When a rollback to a release with grants included a restore, run the procedure again for any agent that you had stopped. Each deletion made after the backup also gets repeated.